**Big style guide repeated on every request**

*Hey folks! Our writing tool puts a very long style guide in Claude's system prompt each time someone clicks "rewrite". I hear the API can cache repeated prompt text. What's the C# for that?*

The feature is prompt caching, and in the Claude C# SDK you mark the system prompt for it with a `CacheControl`. Put the style guide in a `TextBlockParam`, set that block's `CacheControl` to a `CacheControlEphemeral`, and pass the block in a list:

```csharp
System = new List<TextBlockParam> {
    new() {
        Text = longSystemPrompt,
        CacheControl = new CacheControlEphemeral(),
    },
},
```

Here `longSystemPrompt` is the string holding your guide. Keep the explicit `List<TextBlockParam>`, as an array literal won't convert. To check that hits occur, read `response.Usage.CacheCreationInputTokens` and `response.Usage.CacheReadInputTokens`.